**Isn't fallback credit an Opus-only feature?**

*A coworker told me not to bother with Claude refusal tokens for our Sonnet traffic.*

Your coworker is mistaken. Fallback credit redemption, the beta in which a refusal returns a token for a retry on another model, works with ten models across four families:

* Fable: `claude-fable-5-2`, `claude-fable-5-1`, `claude-fable-5`
* Mythos: `claude-mythos-5-2`, `claude-mythos-5-1`
* Opus: `claude-opus-5-6`, `claude-opus-5-5`, `claude-opus-5`
* Sonnet: `claude-sonnet-5-6`, `claude-sonnet-5-5`

Sonnet traffic qualifies if it runs on one of those two versions. When the refusing model doesn't support fallback credit, `stop_details.fallback_credit_token` comes back `null`, and so does `fallback_has_prefill_claim`. Model support is only one requirement, so a listed model can also return `null` for both, for example on a request that is part of a batch.